**Getting Bash-style key behavior in the Claude Code prompt**

Bash users who expect Ctrl+W to erase back to the previous whitespace got that option in Claude Code on August 20, 2026, in version 2.1.238. A day later, 2.1.239 matched Bash for word keys too: punctuation counts as a word separator, Ctrl/Option+→ and Alt+F move to the end of the word, Alt+D deletes up to it, and Ctrl+Y restores the deleted text. This behavior is opt-in, since the default value is `"classic"`. The setting that turns it on is:

```
keybindingFlavor: "readline"
```